**`system_:` and `send_(` compared with Ruby's built-ins**

`system_:` is the Anthropic Ruby SDK's keyword for an agent's system prompt, and `send_(` is the SDK's spelling of its send method. Each carries a trailing underscore so that it does not shadow a method built into Ruby: `Kernel#system` for the first, `Kernel#send` for the second. The underscored forms apply throughout Claude Managed Agents code in Ruby, including updates to an existing agent:

```ruby
updated_agent = client.beta.agents.update(
  agent.id,
  version: agent.version,
  system_: "You are a helpful coding agent. Always write tests."
)
```